**Showing a changed counter in a mod's pane**

Suppose a Claude Code mod, a plugin that draws its own interface, keeps a counter in a module variable and shows it in a pane. Adding one to the variable isn't enough to update the display, because the pane shows what the `ui.render` hook last returned. The button's JavaScript callback has to follow the change with a redraw request:

```javascript
Button({ key: 'more', label: 'Add one', onPress: () => { count += 1; $.ui.invalidate('ui.render') } }),
Text({ children: ['Count: ' + count] }),
```

The call that makes Claude Code draw the mod's sites again is `$.ui.invalidate('ui.render')`.